**Sending floor plans and brochures to Claude**

A real estate startup's developer, Mei, downloads every floor plan picture and PDF brochure from the listing site and then uploads it again with each request. She would rather hand over a link. She also wants to know how large a message is before sending it.

Three releases of the Anthropic TypeScript SDK bear on her setup:

- Version 0.15.0 (2024-03-04) added image inputs for messages.
- Version 0.31.0 (2024-11-01) added message token counting and PDF support.
- Version 0.38.0 (2025-02-27) added URL source blocks for images and PDFs.

URL source blocks, which refer to an image or PDF by its URL, match her wish to pass links. Mei needs version 0.38.0 or later for them. A project on 0.31.0 has images, PDFs and token counting, but it predates URL source blocks.